A pull request on a ticket-resale marketplace proposes replacing the Claude base URL with `com.amazonaws.us-east-2.aws-external-anthropic`. The author reasons that the network team just added a private connection from the VPC, so the application must now point at it.

The reviewer should decline. Claude Platform on AWS, connected through an AWS PrivateLink interface VPC endpoint, involves two different strings:

| Purpose | Format |
| --- | --- |
| Endpoint service name, used to create the interface endpoint | `com.amazonaws.{region}.aws-external-anthropic` |
| Base URL hostname, used by requests | `aws-external-anthropic.{region}.api.aws` |

The hostname is the service's private DNS name. With private DNS enabled on the interface endpoint, it resolves to that endpoint inside the VPC. SDK clients such as Python's beta `AnthropicAWS`, and cURL requests too, keep the same base URL. The thing to confirm with the network team is that private DNS is enabled on the endpoint.